An `unrestricted` cloud environment in Claude Managed Agents (beta) lets sandbox code reach any internet host outside a general safety blocklist, and whatever the agent does on those hosts is done on the developer's behalf. Two consequences deserve thought before this networking mode is chosen. The agent's actions on a site can violate that site's terms of service, and they can result in accounts and records being created there.